**My logs show `thinking` blocks with empty strings. Corrupted?**

*Storing Claude API conversations in a database. Every thinking block has a long signature and zero text. Did my serializer lose it, and are these safe to replay?*

Your serializer is probably fine. A signature with no text is what `display` `"omitted"` returns, and many models default to `"omitted"`. To get readable text, set `display` to `"summarized"` inside `thinking`:

```json
"thinking": { "display": "summarized" }
```

That fragment shows only the `display` field, so add it to the `thinking` settings you already send.

The stored blocks are safe to replay. An empty block is valid as long as it has its signature, and you send it back like any other block. On Claude Opus 5.6 and Claude Sonnet 5.6, an occasional block can be empty even with `"summarized"`.